Finding no earlier record of a defect does not show that the defect is an isolated case. To keep an unsearched history from being mistaken for a clean one, a plant whose quality document library cannot be reached gets the result `no_searchable_history` in place of a recurrence check, and the label never stands for a first occurrence. A lack of prior history is likewise stated outright. This handling comes from `root-cause-capa`, the root-cause investigation skill in Anthropic's Claude for Manufacturing plugin.